**Q: Lusha Talent Sourcing plugin for Claude: what host does it connect to?**

It connects to `mcp-hr.lusha.com`. The plugin's listing in the Claude marketplace on claude.com shows, under "What's included," a connector, meaning the component of the plugin that links to an outside address. That connector is named Lusha Talent Sourcing, the same name as the plugin itself, and its entry reads "Connects to mcp-hr.lusha.com." Because the names match, it helps to keep the two apart: the plugin is the whole package, and the connector is one item inside it, listed alongside the skills `keep-a-list-live`, `leadership-change-sourcing` and `source-movable-talent`.